An office manager at a property firm keeps a record of every integration that staff use with Claude. Before she adds a legal service, she needs the full list of what it exposes.

The LegalZoom connector for Claude, listed in the Claude marketplace, provides eight tools:

```
check-attorney-consultation-entitlements
get_consultation_topics
get_valid_locations
get_attorney_availability
request_attorney_review
attach_document_to_attorney_review
prepare_document_upload
add-bap-to-cart
```

When copying them into her record, she should keep the spelling exact, since two styles appear. Six names use underscores, while `check-attorney-consultation-entitlements` and `add-bap-to-cart` use hyphens. The listing gives the tools by name only. It describes the connector as a whole as offering attorney guidance and tools for business and personal needs.